List parameters in the Claude Enterprise Analytics API use bracket notation, with the parameter repeated for each value:

```
products[]=chat&products[]=claude_code
```

On the cost and usage endpoints, a pagination cursor is bound to the query that issued it. While following a cursor, leave `products[]`, `group_by[]`, `order_by`, the date range, and every filter as they were. Passing an old cursor with any of them changed returns a 400 error. To use different parameters, restart from the first page without a cursor.